`org_user_left` is a Claude Compliance API activity type recording that a user removed themselves from the organization. GET `/v1/compliance/activities` returns it as an `OrgUserLeft` object. Beyond common fields such as `actor`, `id`, `created_at` and `organization_id`, it defines `previous_role`, the role the member held in the organization before leaving. Example values are "user" and "admin". The field is an optional string and may be null.